Refusals still reach users of an aquarium-care chatbot on Claude Opus 5, although the developer believed retries on another model were switched on in the shared client configuration.

The first check for server-side fallback (beta on the Claude API and Claude Models on Google Cloud, Anthropic managed) is the request body. Sending `server-side-fallback-2026-07-01` alone changes nothing; the request must also contain `fallbacks`:

```json
"fallbacks": "default"
```

The field covers one request, so model calls made by the chatbot's own tools don't inherit it.

The second check is the kind of failure, because only a refusal from a safety classifier starts a fallback. If both checks pass, the refusal may be standing by design. With `"default"`, that happens when the category is excluded from server-side fallback, has no recommended model, or has no model left after those the developer can't access are dropped.